**Parallel prompt testing and office data tasks**

Running chained prompts one after another is slower than testing prompts across a whole evaluation suite in parallel. Someone who wants that parallel speed, or who has office work such as analyzing survey responses or processing data, is pointed to the same tool by an expected answer among the evaluation questions in the Claude Cookbook's retrieval augmented generation (RAG) guide, published July 2, 2024. The tool credited with both benefits there is Claude for Sheets.